**Q: Settlement authority in the litigation-legal risk calibration is purely a ladder of dollar amounts, isn't it?**

Not purely. In Pillar 1 of the in-house path of the `/cold-start-interview` skill (litigation-legal plugin, anthropics/claude-for-legal), settlement authority covers the dollar ladder and also special carve-outs. The skill's example of a carve-out is structural relief, which requires the board regardless of the dollar amount.

Materiality thresholds are a separate question in the same pillar. They cover four items: the reserve trigger, the disclosure trigger, the board/audit committee, and escalation to the general counsel only ("GC-only escalation"). At that question, the skill notes an opportunity to collect a seed document, meaning a sample of the company's own paperwork: a reserve memo template or a disclosure checklist.